Many sessions can reference one stored agent in the Claude Managed Agents beta, so a one-off experiment should not alter that shared definition. Clearing the system prompt for a trial run, or granting an extra tool for one job, can be done without editing the agent or adding to its version history. The mechanism is the `agent_with_overrides` form of the `agent` field at session creation. Its changes are session-local: they govern that session, while the agent resource keeps its configuration and its current version.